The search panel in the side menu of the Claude mobile apps is a name-lookup search box, meaning one of the boxes that find items such as projects, artifacts, or members by name. Like the others, it sends the typed terms in the request URL. In a Claude Enterprise organization with a customer-managed encryption key (CMEK), those terms might therefore be recorded in logs outside your key.